**Applying Windows policy to Claude Code inside WSL**

An administrator who already manages Claude Code on Windows can have WSL sessions follow the same policy chain. With inheritance on, the HKLM registry and the Windows managed settings file outrank `/etc/claude-code` and, below that, HKCU. Turning it on takes Windows admin rights, because the switch counts only in the HKLM registry key or in a managed settings file or drop-in stored under `C:\Program Files\ClaudeCode\`. The switch is the managed key `wslInheritsWindowsSettings`:

```json
{"wslInheritsWindowsSettings": true}
```